**Reading `updated_at` in a list response with caution**

`updated_at` in a response from the Compliance API's local session list, `GET /v1/compliance/apps/sessions/local`, is a lower bound on a session's last activity. For a Claude Enterprise session on a user's machine that is still active at a page boundary, or at the upper end of a `created_at` window, the value can momentarily lag the true latest call. The single-session endpoint and the messages endpoint have no such lag: both always reflect the exact latest retained call.